Every request to Claude Fable 5.2 runs with thinking enabled, whether it is a short question or a multistep deep research task. There is no setting that disables it and no second mode to choose from. The one mode on `claude-fable-5-2` is called adaptive thinking: the model itself determines how much to think, and the effort parameter steers that decision.